**Four timing values in the Python refresh sample**

Anthropic's full refresh sample for Linked billing (Claude Platform OAuth, beta) sets its timing in Python like this:

```python
import httpx2  # comes with the Anthropic SDK

REFRESH_MARGIN_SECONDS = 600
REQUEST_TIMEOUT = httpx2.Timeout(10, connect=2)
SECOND_REQUEST_DEADLINE_SECONDS = 4  # keep this under the 10-second read timeout
```

It refreshes once the access token has under 10 minutes left, so call the function for each customer more often than that. It allows 2 seconds to reach `auth.claude.com` and 10 for an answer. A second request goes out only within 4 seconds of the first, which fits the server's 30-second window and never resends a timed-out request.